Once an Anthropic API key is saved in a `.env` file as `ANTHROPIC_API_KEY`, Python code needs two more steps before it can talk to Claude: load that file's variables into the environment, then build a client object for API requests. In the setup from Claude Academy's "Building with the Claude API" course, no key appears in the code at either step. The loading is done by `load_dotenv()` from `python-dotenv`, and the client comes from the `Anthropic` class in Anthropic's Python SDK.

```python
from dotenv import load_dotenv
load_dotenv()

from anthropic import Anthropic

client = Anthropic()
```